Two domain teams at an insurer have each picked the same name for a skill, and a platform engineer wonders what the loader will do. She has also seen a text label turn up where a score should be in an eval result.

The single agent loop kit (anthropics/single-agent-loop-kit) addresses both, with a caveat about testing. Its skill loaders refuse two skills with one name, and they also refuse a skill that links out of the folder. `compare.py`, the script that puts two eval runs side by side, stops on a grade that is not a number. The kit's scripts also escape names from their input before printing them. The README lists all of these as changes made after both real-model runs of the support-desk example, and says they were checked offline only.